A junior analyst at a regional bank has started using Claude for her credit write-ups. She wants Claude to have access to professional credit data and ratings research, but she does not know where to look for such a connection.

The Claude marketplace has a listing for Moody's Credit MCP at claude.com/marketplace/plugins/moodys-analytics. Its tagline reads "Risk insights, analytics, and decision intelligence." The listing describes a product that supplies data and research for credit analysis, including Moody's Ratings credit ratings, entity financials and default risk metrics.

To connect it, she opens that marketplace page and selects the "Add to Claude" link, which opens in a new tab. The same page lists the data categories, the intended uses and the names of the 15 tools, so she can check the fit before adding it.